**Sharing an MCP server with teammates in Claude Code**

To give a team the same MCP (Model Context Protocol) server, take one of two routes. The first is to commit a `.mcp.json` file at the project root with the server listed under `mcpServers`:

```json
{
  "mcpServers": {
    "example": {
      "command": "npx",
      "args": ["-y", "<MCP_SERVER_PACKAGE>"]
    }
  }
}
```

The second is to add `--scope project` to the `claude mcp add` or `claude mcp add-json` command, overriding the default of local scope. Claude Code has an approval step for `.mcp.json` servers, completed by running `claude` in the project folder.